**`latency_s` excludes retry waits and failed attempts**

`latency_s`, as produced by the eval runner scaffold in a hill-climb on a Claude-powered app, counts neither the time spent waiting between retries nor the attempts that failed. A percentile computed from the field therefore reflects none of that time. When retries may be part of the slow tail, meaning the tasks that take longest, record the retry waits and the failed attempts separately.